The session budget cap in Claude Managed Agents (beta) blocks new calls in a session with async tools. Once the session reaches the cap of its budget, new calls don't run. A script learns of this through an error, which it gets for the first call that it makes. A script that makes another call after that error is ended by the server. The ending is not always immediate: the server does it once the script's open calls have results.